**`pausing` versus `paused` when you plan to unpause**

`pausing` and `paused` are two `status.type` values of an agent on a self-hosted Claude Managed Agents server, and only the second is the point at which to unpause. If you unpause before `paused`, a worker can run an open tool call although your client sent no message, or the agent can answer a message from earlier. Reaching `paused` doesn't close everything: custom tool calls and calls that wait for approval can remain open in that state.